`statusLine` is the Claude Code setting that runs a command you supply and renders the result as a status line below the prompt, with context such as the model, the cost, or the git branch. The key is unset by default, so no status line appears until you configure one. User, project, local, and managed settings files can all hold it. Two conditions restrict that: when `allowManagedHooksOnly` is on, or when `disableAllHooks` is set outside managed settings, only the value in managed settings runs.

```json
{
  "statusLine": {
    "type": "command",
    "command": "jq -r '\"[\\(.model.display_name)] \\(.context_window.used_percentage // 0)% context\"'",
    "padding": 2
  }
}
```

This example requires `jq` and runs in a shell.